A museum archivist has tens of thousands of catalogue entries that need short summaries. Nobody is waiting at a screen for them; next week would be fine. Sending them to Claude one at a time, at the standard price, seems wasteful for a job with no urgency.

Batch processing on the Claude Platform fits this case. It processes large volumes of requests asynchronously, meaning the requests are submitted together and the results are not returned in a live back-and-forth, and it does so at reduced cost. The Claude Platform page advertises the saving as "Save 50% with batch processing." For the archivist, the trade is simple: she gives up immediate replies, which she never needed, and sends the catalogue entries as a batch to get the lower price.